**Q: I keep telling Claude how I like my weekly team update laid out, and I've finally got it right. Is that worth a skill? What else do people make them for?**

Yes. An approach you've refined through experience and keep explaining to Claude is a good opportunity for a skill, a packaged method Claude follows automatically. Examples include:

- **Weekly team update:** structures updates as wins, blockers and priorities.
- **Customer feedback analysis:** categorizes responses, identifies patterns and surfaces priority requests.
- **Sales call prep:** researches accounts, summarizes recent interactions and generates talking points.
- **Research synthesis:** evaluates sources, extracts key findings, identifies contradictions and organizes by theme.

Skills need Code execution and file creation turned on.